Full model coverage for measuring a Claude prompt in advance depends on which AWS route a team uses. Two routes put no limit on the model: Claude Platform on AWS and Amazon Bedrock, where the Messages API supplies token counting for all models. A third route restricts the feature to just some models, and that one is named Amazon Bedrock (bedrock-runtime). The "bedrock-runtime" label is what separates the limited option from the complete one.